**Sharing repository context across several Claude chats**

To have a group of Claude chats draw on the same code as background, add the repository content to a project, Claude's workspace for chats that share background documents. The project must be one you haven't shared with other people. If you need the code in only one conversation, add it there instead. Both routes are part of the GitHub integration, which lets Claude read code from your repositories.